A university library prototyped its citation-checking agent on the Claude API, where old catalog lookups are dropped automatically from long sessions. The production home is undecided: central IT favors Google Cloud, while one faculty already works on Microsoft Foundry. The developer needs to know whether the automatic cleanup survives either move.

It does. The cleanup is context editing, which clears selected content such as old tool results before the prompt reaches Claude. It works with the Messages API on the Claude API, on Microsoft Foundry, and on Claude Models on Google Cloud. Google Cloud comes in two variants, Anthropic managed and Google managed, and both are supported.

On every one of these platforms the status is beta, so the beta header `context-management-2025-06-27` stays in the request. The agent keeps its tool result clearing strategy, `clear_tool_uses_20250919`, wherever the library deploys it.